**We built cloud recording into our web app with the Zoom Video SDK and it seems to work, but where do the recordings actually end up? And when can we get at them?**

They end up in the Zoom portal. The cloud recording guide for the Zoom Video SDK for Web, part of the partner-built Zoom plugin in the anthropics/knowledge-work-plugins repository, says that recordings appear in the account after the session ends. The guide ties their availability to the end of the session, so look for them in your Zoom account once the session is over. Cloud recording has to be enabled on the Zoom account in the first place, which the app can check with `recordingClient.canStartRecording()`.